One representative request is all the input that a cache probe uses. The probe, a scratch script for testing prompt caching on the Claude API, is written for the project's own stack. It sends that single request, then sends it again with byte-identical content, and prints the usage meters from both responses. Since the request comes from the real project, the probe spends real tokens and may execute the project's tools.